"Stream-first" names the start-up order of the basic Claude Managed Agents streaming loop for custom tools: the client opens the session's event stream and sends the `user.message` only afterwards, while the stream is live. In TypeScript:

```typescript
const stream = await client.beta.sessions.events.stream(session.id);
await client.beta.sessions.events.send(session.id, {
  events: [{ type: "user.message", content: [{ type: "text", text: "..." }] }],
});
```

The reference custom tool loop is the exception. It reads the session's history when it starts, and the `user.message` is sent before that loop begins.